A school's Microsoft 365 administrator plans to move teachers from one store entry for their Office AI assistant to another, which carries a different ID. He has drafted an email warning everyone that their saved conversations will disappear.

He can drop the warning. In Claude for M365, moving to a different store listing, or to one published with a new ID, keeps the stored data intact. A new listing means a new add-in ID, not new storage.

The embedded browser that Office uses assigns storage by the page's scheme, host, and port, and the add-in's ID is never part of that lookup. All the per-app store listings are served from `https://pivot.claude.ai`, so the new listing reads the same store as the old one. This holds on the same device, since chat history does not sync between devices or browsers.